# Troubleshooting: sign-in to a new managed MCP server fails in Claude Desktop

**Symptom.** An administrator adds a remote managed MCP server that uses OAuth, and users can't sign in to it.

**Expected behavior.** Clicking **Add** or **Connect** in Claude Desktop starts a browser sign-in at the identity provider, meaning the OAuth service run by the server's vendor, such as Box or Google. Afterward Claude Desktop saves the token on the device in encrypted form.

**Why nothing flagged it earlier.** The Enterprise Admin Console offers no connection test for MCP servers, and an **OAuth** setting that doesn't match the server causes the sign-in to fail. Reproduce the problem by signing in to Claude Desktop as a member of the organization and then signing in to the server. Run this same test on each server before announcing it.

**Checks.**

1. *Menu choice.* Read the provider's documentation. If it has you create an OAuth app, client or integration and copy the client ID, the entry needs **Bring your own client**. Otherwise **Auto-register (dynamic client registration)** is the starting point.
2. *Secret.* When the registered client comes with a secret and the provider offers neither a public nor a PKCE-only client type, the secret must be configured too.
3. *Microsoft Entra.* A single-tenant app needs the Directory (tenant) ID in **Tenant ID**, and that field requires **Scope**. For GCC High or DoD tenants, clear **Tenant ID** and enter the issuer `["https://login.microsoftonline.us/<tenant-id>/v2.0"]` in **Authorization server**.
4. *Discovery.* If the provider publishes no discovery document, supply **Authorization URL** and **Token URL** as a pair of HTTPS endpoints. Both are hidden while **Tenant ID** or **Authorization server** is set.